**The inventory agent in Anthropic's thinking examples**

The inventory agent is a small program that a developer builds in the Claude Platform example "Build an agent that thinks across tool calls." It demonstrates two abilities of an agent that uses thinking on the Claude API. First, the agent reasons between tool calls, so thinking can take place after one call and before another. Second, the agent keeps its reasoning from one turn of the conversation to the next, so the earlier thinking is not lost when a new turn begins.